**`BetaExternalKey` provider fields and immutability**

A `BetaExternalKey` is a CMEK external key config in the Claude API's beta organization endpoints. Its provider fields become effectively immutable once any workspace references the config. The reason is that existing encrypted data needs the config in order to be decrypted. A single referencing workspace is enough to trigger this, since the condition is that any workspace references it.